A DevOps engineer, Callum, is debugging why tokens from his build system's identity provider do not line up with what his Anthropic organization trusts. He decodes a token and sees that its `iss` claim looks almost the same as the address a teammate typed in from memory.

Almost the same is not enough. A federation issuer in the Claude API records an external identity provider trusted for the RFC 7523 jwt-bearer grant, and its `issuer_url` must match the JWT `iss` claim exactly.

Callum fetches the stored value with the beta Get Federation Issuer endpoint, `GET /v1/organizations/federation_issuers/{federation_issuer_id}`, using an OAuth access token with the `org:admin` scope, as Admin API keys are not accepted. He then compares the two strings character by character. An issuer stored as follows matches only a JWT whose `iss` is that identical string:

```json
"issuer_url": "https://token.actions.githubusercontent.com"
```